Outtake integrated agent evals, meaning test scenarios that check how an agent performs, from the very beginning of building the Recon Agent, its cyber investigator on Claude. The team arrived at an eval suite that runs many scenarios at once. According to Anthropic's July 2026 article, the suite let the team make sweeping changes safely and with confidence, including model upgrades and full memory-system refactors. The article adds that inexpensive, responsive iteration is particularly crucial in cybersecurity, where attackers adapt the moment they learn a defensive tool exists.